A criminal defense clinic professor worries that he answered the setup questions too quickly and that a wrong choice is now locked in. The cold-start-interview skill in Anthropic's claude-for-legal legal-clinic plugin builds in a check after the practice profile (the clinic's configuration) is written. Claude is told to show the supervision style he picked, whether formal queue, flags or lighter-touch, explain what it means in practice, and ask, "Right call?" Next it shows the practice-area templates table, the documents that the `/draft` command will know how to start, and asks whether anything is missing. Finally it offers a preview of `/ramp`, the student onboarding command, walking him through it as if he were a new student.